Random folder names make it hard for a dog-training app's developer to match launch logs to the agent conversation that produced them. She has been generating her own UUID for every job.

Usable identifiers are already in the script's environment. Her app runs on Claude Managed Agents (beta) with a `self_hosted` environment, and `ant beta:worker poll` calls her `--on-work` script for each work item that it claims from the queue. The poller sets two variables for that script. `ANTHROPIC_SESSION_ID` is the session that the claimed work item represents, and `ANTHROPIC_WORK_ID` is the claimed work item itself.

```bash
mkdir -p "logs/$ANTHROPIC_SESSION_ID"
echo "started" >> "logs/$ANTHROPIC_SESSION_ID/$ANTHROPIC_WORK_ID.log"
```

She doesn't export either one on the host, because the poller provides them. `ANTHROPIC_WORK_SECRET` is different, since the poller leaves it unset.